A new systems administrator is drafting a tight list of hosts that Claude may reach. Afraid of locking people out, he starts adding the login service, the model endpoint, the telemetry collector, and every MCP server. In Claude Desktop on third-party (3P), the egress allowlist `allowedEgressHosts` needs none of those entries for the app to work.

Claude Desktop's own connections for inference, sign-in, model discovery, telemetry export, and MCP servers aren't checked against the list. The update checks that the sandbox virtual machine makes for itself aren't limited by it either. He can remove those hosts and keep only what Web Fetch and in-sandbox commands should reach. One exception applies: if a shell command or a Claude Code HTTP hook calls the gateway, inference provider, OTLP collector, or `api.anthropic.com`, that host does need an entry.